**Spelling underlines in Claude Code look just like error text. Which color formats can I use to change them?**

They match because Claude Code uses your theme's error color for spell-check underlines by default. Override it with the `color` field of the `spellcheck` setting, placed next to `enabled`:

```json
{
  "spellcheck": {
    "enabled": true,
    "color": "yellow"
  }
}
```

The field accepts a color name such as `yellow`, or a value in one of these forms: `#rrggbb`, `#rgb`, `rgb(r,g,b)`, `ansi256(n)`, or `ansi:<name>`. Any value that Claude Code doesn't recognize falls back to the theme's error color, so check the format if your change appears to do nothing.